**Design note: governing custom Skills in a Claude Enterprise organization**

*Context.* Our organization uploads custom Agent Skills, packages of instructions and code for Claude, by several routes: claude.ai, Claude Cowork, the Skills API, and the Claude Console. This note records which controls apply to each.

*Automated scanning.* Claude Enterprise organizations can enable Skill content scanning, and we will. Its coverage is limited to custom Skills uploaded in claude.ai and Claude Cowork. Anything that arrives through the Skills API or the Claude Console goes unscanned.

*Reach of an API upload.* A Skill uploaded to the Claude API is available to all members of the workspace. One person's upload is therefore accessible to the whole workspace without having passed through scanning.

*Manual review.* We handle a new Skill the way we handle a software installation. A Skill of untrusted or unknown origin gets a complete audit first. The reviewer reads `SKILL.md`, scripts, images, and all other bundled resources, and looks for unexpected network calls, odd file access, and operations that go beyond the declared purpose. Review is strictest for production systems with sensitive data or critical operations.

*External dependencies.* Approval at one moment does not settle the matter for a Skill that pulls content from external URLs. That content might carry malicious instructions, and it can change after the review, compromising a Skill that was sound. We record each such dependency and revisit it.

*Retention.* Zero data retention (ZDR) arrangements do not extend to Agent Skills. Both Skill definitions and execution data are kept under Anthropic's standard data retention policy.